**`HAS_APP_PRIVILEGE_TOKEN` and `HAS_ON_BEHALF_TOKEN`**

`HAS_APP_PRIVILEGE_TOKEN` and `HAS_ON_BEHALF_TOKEN` are macros that the developer defines, following the Zoom plugin's Meeting SDK Linux guide, to check at compile time which join-token field exists. If the first is defined, the token is assigned to `app_privilege_token`. Otherwise, if the second is defined, it goes to `onBehalfToken`. When neither is defined, the `#else` branch sets `userZAK`.

```cpp
// Define a macro to check field existence at compile time
#ifdef HAS_APP_PRIVILEGE_TOKEN
    params.app_privilege_token = token;
#elif defined(HAS_ON_BEHALF_TOKEN)
    params.onBehalfToken = token;
#else
    params.userZAK = token;
#endif
```